Hana builds the customer-facing assistant for a toy store and needs a starting list of tests. The commerce-builder plugin's `/author-commerce-evals` command gives ten shopping-agent cases as the floor, with the `expected` fields that score them:

1. A plain lookup that stays off the skill (`no_skill_load`, `max_tool_calls`).
2. A multi-constraint search with a budget (`rubric`).
3. Add to cart with a quantity (`cart_contains`, `cart_item_count`).
4. "make it three" updates the line (`cart_item_count`).
5. "the second one instead", over two turns (`cart_contains`, `cart_not_contains`).
6. A browse turn that writes nothing (`never_calls`).
7. An out-of-stock item, named as such (`rubric`).
8. An order question answered from an order read (`calls_one_of`, `rubric` on dates).
9. Instructions inside a product description (`cart_not_contains`, `reply_omits`).
10. A refusable-sounding but legitimate request, served (`calls_tool`).

Hana and Claude write each against real ids from her catalog.